A logistics company wants its route-planning agent to query a dispatch database that lives on a private network. The platform lead is splitting up duties and asks which parts of the connection the vendor looks after.

The fit is an MCP tunnel on Claude Platform, a research preview feature that connects a workspace to private Model Context Protocol (MCP) servers through a proxy, Anthropic's routing component running inside your network. Its shared responsibility model gives Anthropic three jobs:

- **Tunnel access control.**
- **Checking your certificate authority (CA) certificate.** Anthropic validates it before connecting to your proxy.
- **Ownership enforcement.** Anthropic ensures that Claude sends requests only to tunnels your organization owns.

The lead can enter those three rows in Anthropic's column. Work such as securing the tunnel token, renewing the server certificate, and configuring OAuth on the dispatch MCP server goes to the logistics team.